A sailing school wants an assistant that tells instructors about current conditions in each harbor town before lessons. The school already has a weather feed, and the assistant should have no shell, file, or web access.

One custom tool in Claude Managed Agents (beta) covers this. A custom tool is an entry in the agent's `tools` list with `"type": "custom"`, a `name`, a `description`, and an `input_schema` that describes its parameters. This Python SDK call, where `client` is the SDK client, leaves out the built-in toolset:

```python
agent = client.beta.agents.create(
    name="Weather Agent",
    model="claude-opus-5-6",
    tools=[
        {
            "type": "custom",
            "name": "get_weather",
            "description": "Get current weather for a location",
            "input_schema": {
                "type": "object",
                "properties": {
                    "location": {"type": "string", "description": "City name"},
                },
                "required": ["location"],
            },
        },
    ],
)
```

Claude doesn't execute `get_weather`. The school's code queries the feed and returns the result to the session.